**One Request Through a Sequential Data Science Pipeline**

Anthropic's "Building Effective AI Agents" guide illustrates sequential workflows with a hypothetical company that automates data analysis requests so that insights arrive quickly without bottlenecking its data science team. A sequential workflow has predetermined control flow and defined execution paths, which make agent transitions predictable and leave clear audit trails.

**Stage 1.** A stakeholder submits a request such as "Analyze Q4 sales performance by region."

**Stage 2.** The scoping agent determines whether the analysis is descriptive, diagnostic, predictive or prescriptive. It identifies data sources and methodologies, assesses complexity and routes the request.

**Stage 3.** The data engineering agent extracts data, cleans and validates it, handles missing values and outliers, engineers features and prepares analysis-ready datasets.

**Stage 4.** The analysis agent runs statistical tests, builds models and generates visualizations, or it flags a complex request for a human data scientist with a detailed handoff package.

**Stage 5.** Results are either automatically validated and approved or queued for review by a senior data scientist.

**Stage 6.** Reports, dashboards, model predictions or recommendations are delivered to stakeholders.

The guide recommends this pattern when a task decomposes cleanly into fixed subtasks, accepting latency in return for the higher accuracy of easier, more focused AI calls. It adds two conditions: the availability and performance of every agent are understood, and failures or delays in one agent are tolerable. Branching in sequential workflows can come from software-defined conditional logic on task outcomes or system state, from models that route on intermediate results and context, or from a hybrid offering both reliability and adaptability. Beyond this example, the guide finds the pattern's deterministic behavior suited to document approval chains, compliance checks and regulatory environments where consistency and traceability are critical.